Sometimes a user gives Claude a link in a chat at claude.ai and Claude is unable to open it. The privacy policy exercise in the Claude Academy course AI Fluency for Scientists (beta) anticipates this for its link to Anthropic's privacy policy. The exercise can still go ahead, because there are two ways to get the text to Claude: attach the document itself, or turn on web search.